Rules for using Claude for Education can come from inside the institution as well as from its agreement with Anthropic. A university may have written internal rules about usage, though this is up to each organization. Someone who wants guidance on usage of their account should consult their own university's policies.